**Arguments of the `canUseTool` callback**

The Claude Agent SDK's `canUseTool` approval callback (`can_use_tool` in Python) receives three arguments:

- `toolName`: the tool Claude wants to use, such as `"Bash"`, `"Write"` or `"Edit"`.
- `input`: the parameters Claude is passing to that tool, which vary by tool.
- `options` in TypeScript, or `context` (a `ToolPermissionContext`) in Python: additional context.

The third argument includes optional `suggestions`, which are proposed `PermissionUpdate` entries that avoid re-prompting, and a cancellation signal. TypeScript's `signal` is an `AbortSignal`, while the Python signal field is reserved for future use.